Breaking changes and data resets are both possible for anyone who publishes to or reads from the official registry of Model Context Protocol servers. The reason is its release stage: the MCP Registry is in preview, and either event may happen before general availability. When something goes wrong, the place to report it is the issue tracker of the `modelcontextprotocol/registry` repository on GitHub, found at https://github.com/modelcontextprotocol/registry/issues.